**Q: My finished law-student profile for claude-for-legal is sitting in the plugin cache folder, and there's nothing in the config folder. So I have to redo the whole interview, right?**

A: No. The law-student plugin's cold-start-interview skill looks for a profile at the old cache path:

```
~/.claude/plugins/cache/claude-for-legal/law-student/*/CLAUDE.md
```

If a populated profile is there, meaning one with no `[PLACEHOLDER]` markers, and none exists at the config path, the skill copies it forward to:

```
~/.claude/plugins/config/claude-for-legal/law-student/CLAUDE.md
```

It also tells you what was migrated. Note the condition: the copy applies when the profile exists in the cache but not at the config path, which matches your situation.